The token server in a Zoom Cobrowse SDK integration is where JSON Web Tokens (JWTs) are generated. The Zoom plugin's get-started guide says to generate them server-side to protect the SDK Secret. Its example imports the Node.js `jsonwebtoken` library and signs the token payload with the SDK Secret using the HS256 algorithm:

```javascript
const jwt = require('jsonwebtoken');

return jwt.sign(payload, SDK_SECRET, { algorithm: 'HS256' });
```

The `return` line is the last statement of the example's `generateCobrowseToken` function.